**Q: Part of our page is an iframe from another domain, and Zoom co-browsing doesn't work there. How do we fix it?**

The Zoom Cobrowse SDK doesn't work in cross-origin iframes unless you inject the SDK loader snippet into each such iframe. Same-origin iframes need no extra setup. The `zoom-cobrowse-sdk` skill in the partner-built Zoom plugin for Claude gives this snippet, which defines the global `ZoomCobrowseSDK` and loads the script from `https://us01-zcb.zoom.us/static/resource/sdk/${ZOOM_SDK_KEY}/js`:

```html
<script>
const ZOOM_SDK_KEY = "YOUR_SDK_KEY_HERE";

(function(r,a,b,f,c,d){r[f]=r[f]||{init:function(){r.ZoomCobrowseSDKInitArgs=arguments}};
var fragment=a.createDocumentFragment();function loadJs(url) {c=a.createElement(b);d=a.getElementsByTagName(b)[0];c.async=false;c.src=url;fragment.appendChild(c);};
loadJs('https://us01-zcb.zoom.us/static/resource/sdk/${ZOOM_SDK_KEY}/js');d.parentNode.insertBefore(fragment,d);})(window,document,'script','ZoomCobrowseSDK');
</script>
```

The key it uses is your SDK Key.